Resources created before an error are real resources in the Claude API, and `ant apply`, the `ant` CLI's sync command, notes them in its lockfile `claude-lock.json` despite the failure. A GitHub Actions workflow should therefore save the lockfile whether the apply step passed or not. Grant the job `contents: write` so it can push, and mark the commit step to run regardless of the earlier result:

```yaml
- name: Commit the lockfile
  if: always() # a partial apply still records what it created
```